A 400 can appear when Claude Opus 5.5 receives a Claude Sonnet 5.5 thinking block and the two models were given different system prompts or tool sets. It arrives right at the switch for Sonnet 5.5 to Opus 5.5, and on the return leg for Opus 5.5 to Sonnet 5.5 and back (observed on the Claude API, 2026-12-16). The rejection happens when the preserved-thinking setting `prefix_mismatch_behavior` is `"error"`; under `"drop_block"` the API discards just the blocks from the other model.